Tom supervises junior reviewers and is staring at an empty custom instructions field in his new Claude Project for NDAs. The firm's NDA Review Standards Guide is already in Project knowledge, but he isn't sure what to tell Claude to do with it.

The instructions in the Claude Academy NDA review example give him a model. They direct Claude to reference the Standards Guide for every review and to apply the three-part comment structure consistently: issue identification, then risk level, then a recommendation with alternative language. They also tell Claude to use the correct severity indicators, to flag escalation triggers explicitly, and to run a quality checklist before delivering the review.

Tom doesn't have to write these himself. In the example, Claude drafted them from the firm's reference documents as a Markdown file ready for pasting.